**`slackbot_version`, `default_model`, and `default_environment_id`**

`slackbot_version` in the `updated_fields` of a `ccr_agent_updated` event means that the Claude Tag setting `enabled` changed on a Slack channel or workspace. `default_model` stands for the `model` setting, and `default_environment_id` stands for `environment_id`. These are the Activity Feed's own names, which differ from the setting names. `guest_policy` is spelled the same in both places. The Claude Tag API is a beta feature, and only Claude Enterprise organizations can use it.